**Q: I keep calling `retrieve` on my finished Claude batch and digging around for the summaries. Am I looking in the wrong place? Rust SDK.**

Yes. In the Anthropic Rust SDK, `batches.create` and `batches.retrieve` both return the Message Batch object, which describes the batch through fields such as `id` and `processing_status`. The output of each request comes from a different call, `batches.results`, and you read it one line at a time:

```rust
let batches = client.messages().batches();
let mut results = batches.results(&batch.id).await?;
while let Some(line) = results.try_next().await? {
    let id = line.custom_id;
    // match on line.result here
}
```

The loop ends when `try_next()` yields `None`. Make this call after `processing_status` reaches `MessageBatchProcessingStatus::Ended`, and pair the lines with your requests by `custom_id`, since they arrive in any order.